**Q: Do I need Redis running to test the Redis `SessionStore` example in the Python Claude Agent SDK repo?**

Not for the unit tests. This reference adapter for storing session transcripts has two test modules. The first mocks Redis in-process with `fakeredis` and needs the optional `[examples]` dependency group:

```bash
pip install -e '.[dev,examples]'
pytest tests/test_example_redis_session_store.py -v
```

The second exercises the adapter against a real server and is skipped unless `SESSION_STORE_REDIS_URL` is set:

```bash
docker run -d -p 6379:6379 redis:7-alpine
SESSION_STORE_REDIS_URL=redis://localhost:6379/0 \
    pytest tests/test_example_redis_session_store_live.py -v
```

Each live run writes its keys under a random `test-{hex}` prefix, then finds and removes them with `SCAN` and `DEL` on teardown.